# Planning a client for the Access Transparency log: access, format and reads

A team that already polls the Activity Feed on Claude Platform wants to add verification of its Access Transparency events. Three planning questions settle most of the work.

## Do we need new credentials?

No. The transparency log, Anthropic's signed and append-only record of those events, is read through the Compliance API using the key and scope that the team's Activity Feed poller already has: a Compliance Access Key with `read:compliance_activities`. The log is in beta, and both endpoints and response shapes can change during the beta. Keeping response parsing in one module limits the cost of such changes.

## Must we write a parser from nothing?

The log uses C2SP tlog-tiles, an open specification. A log in this format is served as signed checkpoints, which commit to all entries so far, together with static, cacheable tiles containing hashes and entries. Existing tooling for the standard can parse the log's checkpoints, tiles and proofs. The format also lets a client fetch the hashes and compute each proof locally. Engineers who have worked with the Go module checksum database or Certificate Transparency will recognize the technique.

## Which read matches which goal?

- **"This event from the feed is really in the log."** Use an inclusion proof. It shows that one specific event is present at its position under a checkpoint.
- **"We have seen everything that was committed."** Inclusion proofs cannot establish this. Each one speaks for an event that the team was served, and none shows that the feed listed every leaf (log entry). The log's entry bundles contain all leaves, so the client reads those to obtain the complete set of committed events.